**We already work with A2UI and AG-UI. Does anyone on the MCP side care about playing nicely with those, or with generative UI in general?**

The MCP Apps Working Group does. It maintains MCP Apps, the official Model Context Protocol extension for interactive user interfaces, and one of its in-scope areas is content types and rendering targets. That area covers support for different content types and for methodologies like generative UI. It also covers interoperability with external protocols, and A2UI (https://a2ui.org/) and AG-UI (https://ag-ui.com/) are the two named examples. Both remain external protocols rather than parts of MCP Apps, and the group's remit is how the extension interoperates with them.